**I'd like one log line per finished workflow run in my TypeScript Managed Agents client, saying how it went. Do I have to parse the agent's reply for that?**

You can skip the parsing. With dynamic workflows in Managed Agents (beta), each run closes with a `workflow_run.status_ended` event on the session stream. That event names the run in `workflow_run_id` and carries a `result` object, and `result.type` tells you how the run ended:

```typescript
case "workflow_run.status_ended":
  console.log(`Run ${event.workflow_run_id} ended: ${event.result.type}`);
  break;
```

The fields have the same names in Python: `event.workflow_run_id` and `event.result.type`. One run ending does not finish the session's work, because the agent normally takes a turn on the run's ending notice and can start another run in that turn.